# No commit prompt outside a git repository or without a remote

Outside a git repository there is nothing to nudge about, and without a remote a request to push can't be satisfied. For those reasons the reference Stop hook for Claude Code self-hosted runners, `stop-hook-nudge.sh`, prints nothing in either situation and lets Claude stop. It tests the first with `git -C "$d" rev-parse --git-dir` and the second by checking whether `git -C "$d" remote` returns anything. The variable `d` holds the directory under test, which comes from `$CLAUDE_PROJECT_DIR`. Self-hosted environments are available as a public beta to Team and Enterprise plans.